**Q: We're about to pipe Claude Security posture events into our SIEM. It's just configuration data, so there's nobody to notify, is there?**

There is: tell the people who attest before you start collecting. Attesting means recording, on the Security posture page in claude.ai, how the organization stands on a recommended control, and the Compliance API identifies who did it. Activity Feed activities caused by a person carry their user ID, their email address at the time, and the request's IP address and user agent. The results endpoint's `attested_by` field, where returned, carries their user ID.

These values are personal data. The copies that you store in your security information and event management (SIEM) system outlive the person's membership in the organization.